Trail guides for a hiking app sit in a folder on the server, and the developer has written a helper that opens each PDF and hands the contents over for Claude. He wants fewer lines, and he expects to move the service to async code later.

The Claude Files API in the Python SDK accepts a path directly. Given a `pathlib.Path`, or any other `PathLike` object, the SDK reads the file itself, so the helper can go:

```python
import anthropic
from pathlib import Path

client = anthropic.Anthropic()
uploaded = client.files.upload(file=Path("ridge-trail.pdf"))
```

Passing a path is also async-safe with `AsyncAnthropic`, the SDK's async client, which suits the planned move. The returned `uploaded.id` is what later Messages API requests use as `file_id`. The call needs `anthropic` 0.124.0 or later and no beta header, and the Files API is not offered on Amazon Bedrock or Google Vertex AI.